Cooks on a restaurant line read supplier summaries from a wall-mounted tablet. The screen stays blank until the agent finishes its whole reply, and the owner wants the words to appear while they are being written.

Managed Agents calls this live previews. The stream carries deltas, which are fragments of a message, and the Go SDK (beta API) assembles them. There are four steps.

First, open the session's event stream with this option:

```go
EventDeltas: []anthropic.BetaManagedAgentsDeltaType{"agent.message"}
```

Second, declare an accumulator. Third, give it every event. Fourth, read the text whenever an `event_delta` arrives:

```go
var acc anthropic.BetaManagedAgentsEventAccumulator
for stream.Next() {
    event := stream.Current()
    acc.Accumulate(event)
    if event.Type == "event_delta" {
        fmt.Println(acc.AgentMessageText(event.EventID))
    }
}
```

`acc.AgentMessageText(event.EventID)` is the text so far, so the tablet can replace what it displays with that value each time. The restaurant's code does no string joining of its own.